A parking-app company maintains services in several languages, and each service leaves behind demo collections of agent notes after sales pitches. The platform lead wants one cheat sheet for wiping a collection completely.

Those collections are memory stores in Claude Managed Agents (beta). Deleting one calls `DELETE /v1/memory_stores/{memory_store_id}` and is permanent: the memories and their version history disappear with the store. The method name depends on the SDK:

- Python and Ruby: `client.beta.memory_stores.delete()`
- TypeScript: `client.beta.memoryStores.delete()`
- Go and C#: `client.Beta.MemoryStores.Delete()`
- Java: `client.beta().memoryStores().delete()`
- PHP: `$client->beta->memoryStores->delete()`
- Rust: `client.beta().memory_stores().delete()`
- CLI: `ant beta:memory-stores delete`

Code that sets beta headers by hand sends `agent-memory-2026-07-22` on memory store calls, except on Amazon Bedrock, where the header is `managed-agents-2026-04-01`. Sending the two together on a memory store call returns a `400` error.